# How to follow, redirect, and end ongoing work in Claude Code

These steps cover a Claude Code session with a self-paced `/loop`, where Claude chooses the time of each iteration, and with tasks or agents running in the background.

1. **See when the loop runs next.** At the end of each iteration, Claude calls `ScheduleWakeup` to pick the next run, between one minute and one hour out. A Stop hook can see the pending wakeup in the `session_crons` field of its input.

2. **Check a background task's output.** Ask Claude for it, and Claude reads the task's output file with `Read`. Don't name `TaskOutput` in the request. That tool used to retrieve background output and was removed in v2.1.277.

3. **Redirect an agent.** Claude uses `SendMessage` to reach an agent team teammate, a subagent that it resumes by agent ID or name, or one of your other Claude Code sessions.

4. **Stop a background task or agent.** `TaskStop` takes the ID of a running background task. For an agent-team teammate or a named background agent, it accepts the agent ID or the name. If no task matches, read the error. It shows the ID and description of the background agents still running, including any that were spawned by another agent, so you can find the right target.

5. **End the loop.** Claude calls `ScheduleWakeup` with this input, which cancels the pending wakeup and ends the loop:

```
stop: true
```